For a solar installer's site-survey summarizer, an engineer wrote an access rule meant to admit every worker whose identity begins with `survey-`. None gets in.

In Claude Platform's Workload Identity Federation, a JWT is exchanged for a short-lived Claude API token only when its claims satisfy the federation rule. Despite its name, `subject_prefix` is an exact match against `sub` unless the value ends in `*`. The value `survey-` matches only that literal subject, while `survey-*` matches `survey-north`. The comparison is case-sensitive, so `Survey-north` would still fail.

Two other comparisons apply. The rule's `audience` must appear in the JWT's `aud` claim as an exact match, and when `aud` is an array, one element must match exactly. Every key in the rule's `claims` map is compared with the top-level claim of the same name.